**Which parts of a Claude Code mod's interface can the user interact with from the keyboard, and how do they get from one to the next?**

Among the elements a Claude Code mod draws, `Button`, `Input` and `Select` are the controls that take input. The user presses Tab to move between them and uses whichever one has the focus at that moment. A `Button` runs its `onPress` callback, and an `Input` is a text field that runs `onSubmit` when the user presses Enter. A mod gets the controls from `$.ui.resolve(e)` in its `ui.render` handler:

```javascript
const { Box, Button, Input, Select } = $.ui.resolve(e)
```

To request keyboard focus for the pane that holds these controls, the mod opens the pane with `focus: true`.